After a Friday change to the university's LLM gateway, every request that researchers send in Claude Desktop's hands-off setting ends in an error, and the gateway logs show `413`. The administrator expects an automatic retry, but none comes.

In Auto mode, the session asks the model provider to review Claude's actions. Some errors let Claude Code's built-in safety check take over until it ends on February 16, 2027: `400`, `403`, `422`, or a `500` or `502` without a `request-id` header, when a resend without the review succeeds. When each request that asks for the review gets another error, such as `401`, `404`, or `413`, every Auto mode turn fails. A `500` or `502` whose response has a `request-id` header fails the same way, because the session treats it as the provider's own error. In these cases, the session doesn't resend the request without asking for the review.